**Anything I should save before uploading a plugin version?**

*Writing my first uploader for the Plugins API on Claude Platform. Is there state worth capturing up front in case Create a version fails halfway?*

Record the plugin's `latest_version_id` before you send the request. It marks where the version history stood. If the upload then returns a `5xx` or its response is lost, list the plugin's versions and look at those newer than the one you recorded. Any version that your attempt stored will be among them, and you then check whether one of them is yours.

If you recorded no ID, look at the versions created since your first attempt, so noting the start time helps too. Listing is a read, so the key needs a read scope in addition to `write:plugins`.